Claude Haiku 5.5 supports the browser use tool, which lets Claude navigate, read, and interact with webpages in a browser that your application runs. No other Haiku model is listed for the tool. Through the Messages API, Claude Haiku 5.5 is available for browser use on Amazon Bedrock (bedrock-runtime), on Claude Platform on AWS, and on Microsoft Foundry (hosted on Azure).